**404 from a Claude Mythos model on the Claude API**

*Getting `not_found_error` on a Claude Mythos model. Legacy ZDR org. I expected retention problems to show up as a 400.*

For other models that require 30-day data retention, an uncovered legacy zero data retention (Legacy ZDR) arrangement does produce a 400 `invalid_request_error`. Claude Mythos models report that condition as a 404 `not_found_error` instead. The 404 is ambiguous, though, because it can also mean you don't have access to the model. Ask your account team to confirm your access first, and turn on retention only after that. If retention is the cause, call the model from a workspace with 30-day retention enabled, a setting that covers that workspace's requests to every model.